Full UI control, session tokens, raw media options, and event-driven participant state are the four elements that one Zoom plugin skill names when it describes its intended use. The work it has in mind is building custom Android video experiences on the Zoom Video SDK for native Android apps. That description belongs to `zoom-video-sdk-android`, a skill in the partner-built Zoom plugin for Claude, found in Anthropic's `knowledge-work-plugins` repository on GitHub.